No field in a prospect's intake documents is left silently empty: when none of the prospect's files shows the data, Claude enters "— not shown on file provided". The fields, headings and line labels come from a skeleton that Claude reads before drafting each document and preserves as written, for example `templates/analyst-handoff-template.md` for the analyst handoff or `templates/prospect-summary-template.md` for the prospect summary. These skeletons sit in the `templates/` folder of prospect-intake, a skill in Anthropic's Claude for Financial Advisors plugin.